**Coming from TypeScript, where I call `messages.parse()`. Which Ruby method gives me parsed output from Claude?**

The regular `client.messages.create` does the job. In the Claude Ruby SDK, you pass a class that extends `Anthropic::BaseModel` as the format in `output_config`. The SDK derives a JSON schema from the class, transforms it, and puts the parsed result on the response.

```ruby
client = Anthropic::Client.new

class ContactInfo < Anthropic::BaseModel
  required :name, String
  required :email, String
end

message = client.messages.create(
  model: Anthropic::Model::CLAUDE_OPUS_5_6,
  max_tokens: 1024,
  messages: [{
    role: "user",
    content: "Extract the contact: Priya Nair can be reached at priya@example.com."
  }],
  output_config: { format: ContactInfo }
)

puts message.parsed_output
```

This request goes to Claude Opus 5.6, and `message.parsed_output` holds the answer as a typed Ruby object.